**Q: My plugin's `mcpServers` field lists nothing but `.mcpb` files. I assume I follow the usual rule and edit whatever it points to?**

Not in this case. The cowork-plugin-customizer skill, part of the cowork-plugin-management plugin in Anthropic's anthropics/knowledge-work-plugins repository, normally says to edit the file at the path given by `mcpServers` in `plugin.json`. It treats `.mcpb` files, which are bundled servers, as a separate case. If `mcpServers` points only to `.mcpb` files, the skill says to create a new `.mcp.json` at the plugin root, and the MCP configuration goes there.